**When will Anthropic invoice us for Claude Models on Google Cloud (Anthropic managed)?**

*Our finance team keeps waiting for a bill from Anthropic, since Anthropic runs the service. They also asked me what a "Claude Consumption Unit" is, and I had no idea.*

No invoice from Anthropic is coming. Claude Models on Google Cloud (Anthropic managed) bills through Google Cloud Marketplace, and the charges appear on your Google Cloud bill.

Anthropic meters your usage and reports it to Google Cloud in Claude Consumption Units. One Claude Consumption Unit equals $0.01 USD, so finance can convert by dividing by 100: 2,500 units come to $25.00. Point them to the Google Cloud bill for the charges, and to the **Usage** and **Cost** pages in the Claude Console for usage and cost data.